Code quality can be guarded at two stages when working with Claude Code, according to the description of one Code w/ Claude 2026 session. Core code reviews act as the downstream guardrail, while better input given to Claude Code acts as the upfront one. This pairing comes from the session called "Measure twice, cut once: Closing the gap between AI intent and execution".